An Admin at a customer company may hear about a linked app at several points without having opened the Claude Console. One message arrives when the connection is first made. Another comes once spend hits 80 percent of the app's monthly cap, which is $80 under a $100 USD cap. A third follows if the customer unlinks the app. Members with the Billing role receive the same messages. The sender is Anthropic, and the emails are part of Linked billing, a Claude API beta.